**Q: Which data-consolidate inputs in Claude for Manufacturing are file-only?**

Four inputs have no connector and, according to the data-consolidate skill, never will. Each arrives as an export to the Microsoft 365 folder:

- Actual production output, from the MES (manufacturing execution system), as CSV or XLSX
- Downtime events, from the MES or historian, as CSV
- Inspection and quality results, from the quality system, as CSV or XLSX
- Planning and schedule, from the planning tool, as CSV or XLSX

The skill says of this arrangement, "File-only is the designed path, not the degraded one." Assets and maintenance work orders are different: they come from the CMMS (computerized maintenance management system) connector, or else from the maintenance export.